**Browser isolation for the browser toolset (Anthropic Python SDK)**

Isolation is a safety step for `browser_toolset_20260801`, used through `client.beta.messages`, and it belongs in place before a driver runs against anything but a throwaway profile. Run the browser in one container or VM per session, with a fresh profile and no credentials. Mount nothing beyond the upload roots and the download directory, and share no filesystem with other tools the model can call. The model loop, the toolset and the API key stay outside that container or VM.